**When not to append to `synthetic.conf`**

In two situations, preparing macOS for a Claude Managed Agents self-hosted worker with memory stores (beta) does not involve adding the `mnt` line. If `/mnt` is defined by something else on the machine, halt the setup; the sign is a line beginning with `mnt` that isn't the expected one. If the work was done earlier, skip ahead to building the link. You can tell from `cat -et /etc/synthetic.conf`, which renders tabs as `^I` and line ends as `$`: the finished entry reads `mnt^ISystem/Volumes/Data/mnt$`.